**`aws_region`, `awsRegion`, `aws_region:` and `.region()`**

These four names set the AWS region explicitly on an Anthropic SDK client for Claude on Amazon Bedrock (`bedrock-runtime`). Python takes the `aws_region` keyword argument, TypeScript takes an `awsRegion` property, Ruby takes the `aws_region:` keyword, and Rust calls `.region()` on `bedrock::ClientBuilder`. Each example here targets `us-west-2`.

| SDK | Region setting |
|---|---|
| Python | `AnthropicBedrock(aws_region="us-west-2")` |
| TypeScript | `new AnthropicBedrock({ awsRegion: "us-west-2" })` |
| Ruby | `Anthropic::BedrockClient.new(aws_region: "us-west-2")` |
| Rust | `bedrock::ClientBuilder::from_env().region("us-west-2")` |